One wallet address in TRES Finance can carry separate platform-specific settings for each L2 when it belongs to the `ethereum` chain family, a grouping that includes Ethereum, Arbitrum, Polygon and more. The tres-settings-management skill in the TRES Finance plugin for Claude Code notes that this top-level family is recorded on the internal account, in the field called `parentPlatform`.